**`course_id` and `course_title`**

`course_id` and `course_title` name the course on a Claude Academy enrollment, an Admin API object whose `type` is `academy_enrollment`. The first is the course's ID. The second is its title in English, and is `null` when the course isn't offered to your organization. A member has at most one enrollment in any course.

```json
"type": "academy_enrollment",
"course_id": "acco_tk9do23ky8ac",
"course_title": "Claude Code 101"
```